**Questions and answers: reading the resume result in Claude Desktop's `main.log`**

*Which line tells me whether an SSH host can resume sessions?*
For Linux and macOS hosts, it is the newest line in `main.log`, in the logs directory of the device running Claude Desktop, that contains `[SSH] Whether conversations on <host> may be resumed here:`. Before version 18.19841.0 the text is `[SSH] Whether Claude Code on <host> goes to Amazon Bedrock and is held to it:`. The final word is the result, and a qualifying host shows `bound`.

*My line ends in `launcher_file`, and a colleague's ends in `launcher_file_not_told`. Are these the same?*
They differ. A launcher is what Claude Code is started through on hosts that have one. `launcher_file`, like `install_lacks_launcher` and `host_goes_by_launcher`, says that the host has a launcher that locates Claude Code itself. `launcher_file_not_told` belongs with `lost` and `no_claude_code`: the connection dropped, or the host didn't say yet which Claude Code or launcher it has, and the user should try again.

*What about `launcher_not_told`?*
It has three possible causes. The host's managed settings can't be read, the launcher named in them can't be used, or the host gave no answer about it.

*How do I tell a slow host from a bad answer?*
Slowness shows as `timed_out` or `silence`, which mean that the host or the launcher took too long to answer. A bad answer shows as `run_failed`, `not_json` or `too_much`, which refer to this command:

```bash
claude auth status --json
```

Those three words mean that the command exited with an error, or that it printed something other than its answer.